Two identities anchor the review of cash and supporting schedules in a Leveraged Buyout (LBO) model. Ending Cash = Beginning Cash + Net Cash Flow applies where a cash flow statement exists, and Beginning + Changes = Ending applies to roll-forward schedules, which also need correct links to the main statements. The cash flow review further covers the starting income figure, the treatment of non-cash items and the signs on working capital changes. Claude is given these checks by the lbo-model skill in the model-builder plugin of anthropics/financial-services.